A spreadsheet add-in helps accountants untangle broken formulas. On Claude Opus 5, a side pane showed the model's reasoning as it arrived. After the switch to Claude Opus 5.6 the pane stays blank for a while, and on hard workbooks the add-in's client gives up waiting.

The timing of thinking summaries, the condensed accounts of the model's reasoning, explains both symptoms. Claude Opus 5.6 sends each summary only after the reasoning ends, so nothing fills the pane in the meantime.

The pane has two possible fixes. The developer can replace the streamed summaries with thinking titles, which are in beta, or show progress some other way. The dropped requests need a separate fix: a client that waits for text needs a higher timeout on Claude Opus 5.6, and so does any setup that uses LiteLLM.